Not every scan after the first one covers the same ground. In Claude Security, a beta capability on Enterprise plans, Claude looks at what changed in the code and then picks either a full scan or an incremental one, weighing risk, complexity, the scan effort, the project's settings and scope, and the time that has passed. To confirm which kind ran and see the changes it scoped, open the Activity tab.